**Letting colleagues create and share artifacts in Claude**

Before people in a Claude Team or Enterprise organization can build artifacts, publish them to a shareable page hosted by Anthropic, and pass them to coworkers, an admin has two switches to set. The prerequisite sits under Organization settings > Capabilities and is named "Cloud code execution and file creation." Once that is on, the admin opens Organization settings > Artifacts and turns on the setting called Artifacts.